The Faraday connector for Claude has write tools prefixed `create_` that change the user's account on Faraday, a customer context platform. Its Claude marketplace listing includes these:

```
create_account
create_attribute
create_cohort
create_connection
create_dataset
create_market_opportunity_analysis
create_outcome
create_persona_set
create_place
create_recommender
create_scope
create_stream
create_target
create_trait
create_upload
create_use_case
create_webhook_endpoint
```

Several match Faraday resources such as Cohorts (populations), Outcomes (propensity models) and Scopes (a population plus a payload).